**Prior Auth Review sample skill: settings an Organization Owner checks**

The Prior Auth Review sample skill calls for a settings check in Claude.ai before an Organization Owner on a Team or Enterprise plan uploads it. The Owner opens Organization settings, searches for "Skills" and clicks the first result. There, the Owner makes sure that two switches are both turned on: the one for skills and the one for code execution.